When a field is absent from a Claude Code plugin's settings file, a bash script can either substitute a fallback or skip the field. Substitution uses the emptiness test `[[ -z "$VALUE" ]]` and then assigns something like `VALUE="default_value"`. Skipping uses a two-part condition, `[[ -n "$OPTIONAL" ]] && [[ "$OPTIONAL" != "null" ]]`, so that both an empty result and a literal `null` count as unset. These are the "Field with Default" and "Optional Field" patterns for `.claude/plugin-name.local.md` files in the plugin-settings parsing reference of Anthropic's plugin-dev toolkit.